Because the Anthropic TypeScript SDK (`@anthropic-ai/sdk`) doesn't validate requests against their types at runtime, a parameter missing from those types can still be sent. `POST` requests usually carry it in the body, and `GET` requests usually carry it in the query. Two kinds of call lose it silently: `DELETE` requests, and methods like `client.messages.batches.retrieve()` that define no query or body parameters. To get the parameter past the TypeScript compiler, mark it with `// @ts-expect-error`.

```typescript
client.messages.create({
  max_tokens: 1024,
  messages: [{ role: "user", content: "Hello, Claude" }],
  model: "claude-opus-5-6",
  // @ts-expect-error baz is not yet public
  baz: "undocumented option"
});
```